**A `wait` call does not make the API wait**

The `wait` tool (`wait_20261101`) in the Claude beta Messages API is what the model calls while a tool call is still running, but the API performs no waiting when that happens. Timing is the caller's job. After a `wait` call, the application sends its next request as soon as a result is ready. It also sends the request if a time limit runs out first, meaning either a `timeout_seconds` value in the `wait` call's input, if there is one, or the caller's own `max_wait_seconds` setting on the tool definition.